Showing a streamed reply to users usually requires just the words Claude wrote. In the Claude Python SDK, `client.messages.create(..., stream=True)` yields the stream's events and leaves the developer to parse them manually for the text. The SDK can do that extraction itself and drop everything else, as in this code, which uses an existing `client`, `model` name and `messages` list:

```python
with client.messages.stream(
    model=model,
    max_tokens=1000,
    messages=messages
) as stream:
    for text in stream.text_stream:
        print(text, end="")
```

The automatic filtering comes from `client.messages.stream()` together with `stream.text_stream`.